**Embedded video player, nothing usable in the accessibility tree. How does Claude press play, and who works out which frame gets the click?**

Claude switches to looking at pixels, and the frame question is yours to solve. With the Claude API's browser use tool (`browser_toolset_20260801`), supported models such as `claude-opus-5-5` handle content that the tree doesn't describe by calling `screenshot` and `zoom` and then clicking by coordinate. Embedded video often has no useful node, and the same goes for remote-desktop surfaces, canvas-rendered interfaces, heavily virtualized lists, and elements inside cross-origin iframes. The click arrives as an `x` and `y` pair in viewport pixels. Your executor, the application code that drives the browser, resolves which frame that point lands in before it performs the click.